**I edited my denied message in Claude Desktop and still got blocked. It had an attachment. What did I miss?**

Probably the attachment. When an Inference hooks check (your Claude Enterprise organization's AI security server allowing or denying prompts) rejects a message, editing is the right move in claude.ai, including Claude Desktop and the mobile apps. Edit the denied message or an earlier one. Posting a corrected copy as a new message doesn't help, since the original stays in the conversation that is sent.

On the web and in Claude Desktop, though, an edit resends the message's attachments unless you remove them. If the file holds the denied content, remove it while editing. Opening a new chat also works.